A developer looking for an extra safety filter to turn on in the Claude API will not find one, because Anthropic offers no additional opt-in filter. More moderation is still possible, but it takes the form of a layer that the developer builds into their application. What is already active without any setup is the set of real-time safeguards that Anthropic applies to API inputs and outputs by default.